**Q: I'm trying to work out where AI agents would actually pay off at my company. Does Anthropic have anything showing what real businesses are doing with them?**

Yes. Chapter 2 of Anthropic's guide "Building effective AI agents," titled "Common use cases and applications for AI agents," looks at how organizations are deploying Claude-powered agents. It covers coding (Augment Code), data analysis (Grafana), customer support and operations (Intercom and Assembled), legal work (Thomson Reuters and Legora), marketing (Advolve) and, as a vertical spotlight, financial services (Inscribe). The stated purpose matches your question: the guide says real-world implementations reveal patterns that can inform strategic decisions and help you identify the highest-impact opportunities inside your own organization.